**Q: I work on the operations side of an advisory firm, and I'm not an advisor myself. A colleague told me the Black Diamond plugin for Claude is meant for people like me too. Was she correct?**

She was. The Black Diamond plugin in the Claude marketplace, which connects Claude to Black Diamond's client, portfolio, and performance data, is described in its listing as built for both advisors and operations teams. The listing gives three situations it has in mind for these users: prepping for client meetings, researching billing questions, and scanning the book for opportunities. For billing questions, the listing also says the plugin lets users review fees and transactions.